The `client.Beta.Sessions.Events.NewToolRunner` method of the Anthropic Go SDK accepts a context, a Claude Managed Agents session ID and an `anthropic.SessionToolRunnerOptions` value, in that order. Its return value is a session tool runner, which executes allowed custom tool calls. Release it with a deferred `Close()` and drive it by ranging over `All()`. In this example `runCtx` is a cancellable context and `runTests` is your tool.

```go
runner := client.Beta.Sessions.Events.NewToolRunner(runCtx, session.ID, anthropic.SessionToolRunnerOptions{
    Tools: []anthropic.BetaTool{runTests},
})
defer runner.Close()
for _, err := range runner.All() {
    if err != nil && !errors.Is(err, anthropic.ErrSessionTerminated) {
        panic(err)
    }
}
```